# Worked Example: Reading a Get RBAC Group Response

An engineer at a Claude Enterprise organization calls Get RBAC Group, the beta organization endpoint of the Claude API that retrieves one RBAC (role-based access control) Group by ID. The RBAC Groups API is available to Claude Enterprise organizations only. The call returns a `BetaRBACGroup` object, and the example 200 response looks like this:

```json
{
  "id": "rbac_group_012rppKaSVsmTo6NqRDXQXNF",
  "created_at": "2024-10-30T23:58:27.427722Z",
  "name": "Engineering",
  "role_ids": [
    "rbac_role_016J8xVtKpDq3Wy9ZmN2hR4s"
  ],
  "source_type": "direct",
  "type": "rbac_group",
  "updated_at": "2024-10-30T23:58:27.427722Z"
}
```

**Which group is this?** The `id` is `rbac_group_012rppKaSVsmTo6NqRDXQXNF`, which starts with the prefix `rbac_group_`. The `name` field gives the readable label, `"Engineering"`.

**What kind of object is it?** The `type` field says `"rbac_group"`. A separate field with a similar name, `source_type`, has the value `"direct"` in this sample, and the two should not be confused.

**Which roles are listed?** `role_ids` is an array. It holds one entry here, `rbac_role_016J8xVtKpDq3Wy9ZmN2hR4s`, and the `rbac_role_` prefix sets it apart from the group's own ID.

**What dates does the record carry?** There are two timestamps, `created_at` and `updated_at`. In this sample both read `"2024-10-30T23:58:27.427722Z"`.

Altogether the example response has seven fields: `id`, `created_at`, `name`, `role_ids`, `source_type`, `type` and `updated_at`.